The Python SDK method `client.beta.sessions.events.send` takes a `session_id` and a list of `events`. To give an existing Claude Managed Agents (beta) session an outcome, a target result graded by a rubric, the list holds a `user.define_outcome` event. `RUBRIC` below is a string of markdown scoring criteria, and `session` is the already created session:

```python
client.beta.sessions.events.send(
    session_id=session.id,
    events=[
        {
            "type": "user.define_outcome",
            "description": "Build a DCF model for Costco in .xlsx",
            "rubric": {"type": "text", "content": RUBRIC},
            "max_iterations": 5,
        }
    ],
)
```

The agent begins as soon as the event is received, and no additional user message event is required.